Ines builds a trip-planning assistant for a cycling club. The model needs to read a forecast and talk about it, while her web dashboard needs the temperature as a number. So far she has been pulling numbers out of the prose with regular expressions.

A tool on a Model Context Protocol (MCP) server can serve both audiences from one call. In the Python weather server tutorial for MCP (version 2026-07-28, Python MCP SDK 2.4.0 or higher), every tool, meaning a function the model can call, hands back its result in two forms:

- `content` carries text meant for the model to read.
- `structured_content` carries the same data as JSON matching the tool's output schema, which tells clients what shape of data to expect. Applications use it directly.

Her dashboard can take `temperature` from each entry of `periods` in `structured_content`, and the model reads lines like `Temperature:` and `Wind:` in `content`.